**Q: where does the system prompt go in a python messages.create call?**

It goes in the `system` parameter of `client.messages.create`. With the Claude API in Python, you write the system prompt (the instructions that guide how Claude responds) as a plain string and pass it as its own argument, next to `model`, `messages` and `max_tokens`:

```python
system_prompt = "You are a patient math tutor."

client.messages.create(
    model=model,
    messages=messages,
    max_tokens=1000,
    system=system_prompt
)
```

Here `model` holds your model name and `messages` holds the conversation. A triple-quoted string works well when the instructions run over several lines. One caution: the API doesn't accept `system=None`, so leave the argument out entirely when you have no system prompt to send.